**Q: We have one repo still on GOPATH and a newer workspace containing several modules. I'm assuming the gopls plugin for Claude Code covers both setups?**

That assumption holds. Go LSP (gopls), the Claude marketplace plugin that integrates the official Go language server into Claude Code, supports three modes: Go modules, multi-module workspaces and GOPATH. Your older repository falls under GOPATH mode, and the newer one, with several modules in one workspace, is the multi-module case. A project organized as a single Go module is covered by the remaining mode, Go modules.